Forced tool use is a request setting that makes a tool call mandatory instead of leaving the decision to the model. On Claude Sonnet 5.6, whose Claude API model ID is `claude-sonnet-5-6`, it is one of the settings that can return a 400 error, so the request fails. Agentic tool use remains a typical workload for this model; the warning concerns forcing the call. Anthropic covers the setting under "Request requirements" at https://platform.claude.com/docs/en/models/sonnet-5-6/migration-guide#request-requirements.